`model`, `system` and `tools` are settings of the agent object in Claude Managed Agents, supplied when the agent is created, for example through `$client->beta->agents->create` in the PHP SDK. A session can still run with different values. Passing the `agent` parameter in its `agent_with_overrides` form overrides them, and the override applies to that session only. Other sessions that reference the agent continue to use the values set on the agent.